**Q: We're setting up a nightly pipeline that audits workspace members through Anthropic's Admin API. No human is around when it runs. What has to exist on the Anthropic side, and can our automation create all of it?**

One piece needs a person. Automated workloads such as CI should not log in interactively. They use workload identity federation, in which the job exchanges its JWT for an access token under a federation rule. For Admin API access, the rule has `oauth_scope: org:admin` and targets a service account whose `organization_role` is `admin`.

A human must create this particular rule in the Claude Console. Once it exists, the pipeline points the SDK or the `ant` CLI at it with the federation environment variables, such as `ANTHROPIC_FEDERATION_RULE_ID`, and the token exchange happens automatically.